A wine shop's pairing assistant, built on Claude Opus 5.6 with the Messages API, looks up a dish's ingredients and immediately searches the cellar. Its developer reads the logs and finds no reasoning between the two lookups, even when the recipe turns out to be heavily spiced.

The missing piece is interleaved thinking, which is reasoning that Claude does between tool calls. It belongs to adaptive thinking, where Claude determines when a result needs more thought. Claude Opus 5.6 often skips that thinking when the next call is obvious, so some gaps in the log are expected.

When the model moves on too fast, the developer has two remedies. One is to raise the effort setting. The other is to add a line to the system prompt that asks Claude to reflect on each tool result before acting.